Hana has just joined a product team and sees coworkers mention @Claude in their Slack channel. She cannot tell what the assistant is able to reach from there, and she would like to know before she asks it for anything.

Claude Tag can answer that itself. Hana posts this question in the channel:

```text
@Claude what can you access from this channel?
```

The question checks the channel's connections. When the channel is missing a connection, an admin can add it, so Hana would take that request to an admin.

If all she wants is a recap of the conversations that happened before she arrived, the answer will not hold her up. Claude Tag's catch-up use case, which summarizes Slack threads and channels, needs no connections and works on Slack history alone.